**The `overridden` message and the policy message in Claude Desktop SSH sessions**

The `overridden` message says that the sandbox policy isn't fully applied on the host. The policy message is a separate one, which a session can show when the host's settings replace the Claude Desktop policy. With Claude Desktop 3.6556.1 or later, a session that shows one of them doesn't add the other until the first no longer applies. The OpenTelemetry collector still receives the event of the check whose message is held back, and the **Sandbox** row of `/status` still shows the sandbox's state.